**Q: I have a stack of PDF reports. Do I need to run them through a text extractor before I can get Claude to work with them over the API?**

No separate extraction step is needed. Claude can read and analyze PDF files directly through the Claude API, so you send the file itself and ask your question about it. You encode the PDF as base64 (a way of representing binary data as a text string), put it in a content block of type `"document"` with the media type `"application/pdf"`, and add a text block containing your instruction. A simple case is a Wikipedia article about Earth saved as a PDF and sent with the prompt "Summarize the document in one sentence", which Claude can read and summarize. This direct handling is what makes Claude useful for document processing.